The Claude API bill at a community radio station keeps climbing, and its lone developer wants to know which tools are worth optimizing. There is a genre tagger with dozens of sample tracks in its prompt, an archive helper that loads decades of program notes, a script that formats listings under unchanging rules, and a listener chat that runs for many turns.

Each matches one of the four workloads for which prompt caching is especially useful: prompts with many examples, large amounts of context or background information, repetitive tasks with consistent instructions, and long multi-turn conversations. Caching lets the API resume from a prefix (the opening portion of a prompt) that a recent query already cached, lowering cost and latency.

On the Messages API, the developer opts in with `cache_control`, at the top level of the request or on individual content blocks.